A wealth adviser hears a company mentioned by a colleague and has nothing beyond its ticker symbol: no filings, no model, no notes. He wants a thorough written background on what it does, who runs it and the industry around it.

A ticker is enough for Task 1, Company Research, of the initiating-coverage skill in Anthropic's anthropics/financial-services repository. The skill builds first-time equity research reports in five tasks, and this one lists only a company name or ticker as its prerequisite, with no dependence on other tasks. It researches the business, management and industry, and delivers a research document of 6-8K words (6,000-8,000) as a .md file. The skill tells Claude to deliver that file and nothing else.

A request in this form starts it:

```
"Use initiating-coverage skill, Task 1 for Tesla"
```